Approval of a Sign in with Claude request (beta) covers the login and the identity details that the app asked for. It gives the app no right to use Claude on the user's behalf, and it gives the app no way to bill the user. When a developer wants customers to pay for the Claude usage inside a product, the feature to use is Linked billing, which is separate from sign-in.